**Q: What permissions should I give the GitHub token for the Sentry autofix quickstart, and is there anything to worry about with CI?**

For the Sentry autofix quickstart in `anthropics/claude-quickstarts`, create a fine-grained token scoped to the one repository being fixed. Give it Contents: read and write and Pull requests: read and write, and put it in `.env` as `GITHUB_TOKEN`. Leave Workflows at no access, so that GitHub itself rejects any push that adds or edits a workflow file. CI does need attention. A pipeline that runs on every pushed branch will also run the branch the agent pushes, before anyone has reviewed it, so keep secrets out of reach of push-triggered workflows.